**`OTEL_LOG_TOOL_DETAILS=0` and plugin names**

`OTEL_LOG_TOOL_DETAILS=0` is the setting that keeps third-party plugin names out of Claude Code's OpenTelemetry data. It became relevant with version 2.1.348 on December 15, 2026, when cost, token and API request data started naming third-party plugins and their skills for users signed in to Claude. Setting the variable to zero left those names out:

```
OTEL_LOG_TOOL_DETAILS=0
```